**The file listing call is erroring and I need the results today**

*My `scope_id` list request for a Claude Managed Agents session keeps returning an error. Can I rescue the outputs some other way?*

Yes, the agent itself can hand them over. Send a follow-up `user.message` event asking it to `read` each file under `/mnt/session/outputs/` and return the contents. The file bodies stream back to you as `agent.message` text. The same fallback helps when an older SDK lacks `scope_id`, the Files API filter that selects one session's files.

Two limits apply. It works for text files only, so binary outputs can't come back this way, and every file body costs output tokens. Use it to get unblocked, and keep listing and downloading through the Files API as your primary path.